**Computer use as a client-side tool**

"Client-side" is the category that computer use belongs to among Claude API tools, and it fixes who does what. Your application supplies the desktop environment and carries out each action that Claude asks for. Anthropic's part is to process the screenshots and action requests in real time. Anthropic neither hosts the environment nor retains that data.